A player of a text-adventure game steps away for dinner, returns, types "open the door" and sees an error. The logs show a 404 from the Claude Messages API. The game sends only the newest move each turn and relies on the server to hold the story.

That server-held conversation is a message thread (beta, header `message-threads-2026-08-12`). When the API can no longer continue one, the continue request fails with a 404 error whose code is `thread_not_found`. The fix is a replay:

1. Take the game's own copy of the full conversation and include the new move.
2. Send it in a new request with `"thread": {"type": "create"}`, adding `system` and `tools` again.
3. Use the new response `id` as `previous_message_id` on the next continue request.

The SDK thread helper performs this replay automatically. A game that sets the `thread` field itself has to implement it.